`s3.upload_file` is the `boto3` Python call that the August 2024 Claude Cookbook tutorial for Claude 3 Haiku uses to place a finetuning dataset on Amazon S3. For finetuning on Amazon Bedrock, the training data should be available on S3, so the tutorial writes its sample file to a bucket that the user controls. The three arguments are the local file path, the bucket name and the destination path:

```python
import boto3

dataset_path = "datasets/json_mode_dataset.jsonl"
bucket_name = "YOUR_BUCKET_NAME"
s3_path = "json_mode_dataset.jsonl"

s3 = boto3.client("s3")
s3.upload_file(dataset_path, bucket_name, s3_path)
```